**Study notes: rules and their exceptions for Managed Agents memory stores**

Memory stores give a Claude Managed Agents agent persistent memory across sessions. Several of their rules are easiest to remember together with the condition that narrows them.

**Release status.** Memory stores are in beta on every model. On each supported platform, the API that provides them is Managed Agents. *Exception:* none; choosing another model doesn't change the beta status.

**Availability on Google Cloud.** Claude Models on Google Cloud (Anthropic managed) offers memory stores in beta for all models. *Exception:* sessions on self-hosted environments aren't supported. The limit follows the environment that the session runs on, not the model.

**Zero data retention.** Memory stores are not eligible for zero data retention (ZDR), so a workload bound to ZDR can't rely on them. *Exception:* self-hosted Managed Agents under Legacy ZDR. Both parts of that phrase matter, since the exception requires self-hosting and Legacy ZDR together.

**Beta headers on the Claude API.** A memory store call uses `agent-memory-2026-07-22`. Adding `managed-agents-2026-04-01` to the same call returns a 400 error, which makes a doubled header an early thing to check when such a call fails. *Boundary:* session endpoints use `managed-agents-2026-04-01`, and attaching a store to a session is a session endpoint call. An application that both edits memories and starts sessions ends up using each header, but on different requests.

Self-hosting appears twice in these notes with opposite effects: it removes memory store support on the Google Cloud platform, and it is one of the conditions of the ZDR exception.